**Plans and billing for `/code-review`**

`/code-review`, the Claude Code command that checks your branch's changes for correctness bugs, works on any plan. The review runs inside your own session, and it is counted the way the rest of that session is counted. If the session draws on your plan's usage, the review draws on it too. If the session is paid through API billing, the review is billed in the same manner.